Carrier accounts, payment methods and Luma rulesets each have a listing tool that Claude can be given: `list_carrier_accounts`, `list_payment_methods` and `list_luma_rulesets`. Reports and scan forms have the creation tools `create_report` and `create_scan_form`, and carrier metadata has `carrier_metadata`. The plugin that supplies all six is EasyPost, which appears in the Claude marketplace and connects a user's EasyPost shipping account.